Even a one-sentence system prompt is written as a slice when a Go program calls the Claude API through the Anthropic Go SDK. A recipe assistant that wants metric measurements, for instance, wraps its instruction in an element with a `Text` field:

```go
System: []anthropic.TextBlockParam{
	{Text: "Give all quantities in metric units."},
},
```

These lines belong inside the `anthropic.MessageNewParams` literal passed to `client.Messages.New`. The field that receives them is `System`, and its type is `[]anthropic.TextBlockParam`.